**I was planning to dump everything about my project into CLAUDE.md on day one. More context is better, right?**

Anthropic advises otherwise. CLAUDE.md is the file that gives Claude Code persistent context about a project, and Anthropic's November 25, 2025 guide acknowledges the temptation to make it comprehensive right away, then says: "Resist that urge." The reason is that CLAUDE.md is added to Claude Code's context every time, so from a context engineering and prompt engineering standpoint it should stay concise. When there is more material than fits in a short file, one option the guide offers is to break the information into separate markdown files and reference them inside CLAUDE.md.